"Correct, but nobody talks like that," says a Dutch tester about the push notifications of a meditation app. The developer generates them with Claude Opus 5.6 from English originals and has been rewriting stiff phrases by hand.

A prompt change on Claude Platform addresses this. For enhanced fluency in multilingual output, Claude can be prompted to use "idiomatic speech as if it were a native speaker." The phrase pairs well with naming the input and output languages explicitly, which improves reliability.

The developer puts both in the system prompt, where an instruction stays stable across turns:

```text
Translate the user's message from English to Dutch. Use idiomatic speech as if you were a native speaker. Respond with only the translation.
```

Dutch isn't among the languages in Anthropic's Global-MMLU benchmark table, so the developer tests the results with his Dutch reader.